**How do I call Claude on Amazon Bedrock from PHP with my AWS keys?**

*I have an access key, a secret and a session token in environment variables. What does the PHP client setup look like?*

Import `Anthropic\Bedrock` from the Anthropic PHP SDK and build the client with `Bedrock\Client::withCredentials`. That client talks to Amazon Bedrock's `bedrock-runtime` endpoint. Watch the argument names: the session token goes in `securityToken`, and the output limit is the camel-case `maxTokens`.

```php
<?php

use Anthropic\Bedrock;

$client = Bedrock\Client::withCredentials(
    accessKeyId: getenv('AWS_ACCESS_KEY_ID'),
    secretAccessKey: getenv('AWS_SECRET_ACCESS_KEY'),
    region: 'us-west-2',
    securityToken: getenv('AWS_SESSION_TOKEN'),
);

$message = $client->messages->create(
    maxTokens: 256,
    messages: [['role' => 'user', 'content' => 'Hello, world']],
    model: 'global.anthropic.claude-opus-4-6-v1',
);
echo $message->content[0]->text;
```

The reply text is in `$message->content[0]->text`. Models numbered 4.6 or lower, including this one, don't support API version `2026-10-21` on Bedrock, so pin the SDK to the last major version before that API version.